Inspecting and managing Model Context Protocol (MCP) servers from code improved in version 0.2.21 of the Claude Agent SDK for TypeScript. For introspection, the `McpServerStatus` type received `config`, `scope` and `tools` fields along with a new `disabled` status. For managing the connections themselves, the release supplied two methods, one to reconnect a server and one to toggle it:

```ts
reconnectMcpServer()
toggleMcpServer()
```